The CC0 1.0 Universal public-domain dedication that covers data submitted to the official MCP Registry is perpetual, irrevocable and worldwide. By submitting Model Context Protocol (MCP) server metadata or other data to the Registry, which is in preview, the submitter waives any moral rights in those contributions to the fullest extent permitted by law. The submitter also agrees that they have the legal right to make the dedication, meaning that they own the copyright or have permission from the copyright owners, and that they intend to make it.